An engineering manager is writing an internal note for new hires about the payment tools the team's AI agent can call. He remembers that several of them share the same opening words, but he cannot recall how many there are or how each name ends.

The tools he has in mind belong to the Stripe Model Context Protocol (MCP) server, which defines tools that AI agents can use to interact with the Stripe API and search Stripe's knowledge base. Four of them begin with the `stripe_api_` prefix:

```
stripe_api_search
stripe_api_details
stripe_api_read
stripe_api_write
```

They are four of the 11 tools on the Stripe connector's listing in the Claude marketplace. His note should keep them apart from `stripe_implementation_planner` and `stripe_analytics`, which start with `stripe_` but do not carry the `stripe_api_` prefix.